# FAQ: putting a Claude agent on a timer

**Can Claude Managed Agents run an agent without my code starting each session?**
Yes. A scheduled deployment holds a recurring cron schedule, and whenever the schedule fires it creates a session on its own. The feature is meant for work that arrives at a predictable cadence. An hourly monitor, a nightly triage pass and a weekly compliance scan are typical uses.

**How do I express the timing?**
The deployment's `schedule` object has three fields: `"type": "cron"`, a cron `expression` and an IANA `timezone`. This one fires on Fridays at 8:00 PM New York time:

```json
{"type": "cron", "expression": "0 20 * * 5", "timezone": "America/New_York"}
```

**Can a monitor fire every 30 seconds?**
No. One minute is the finest granularity that a schedule can express.

**How can I tell that my expression means what I think it means?**
Read `schedule.upcoming_runs_at` on the deployment object, which lists the next fire times. For the Friday schedule above, an entry such as `"2026-05-09T00:00:00Z"` is correct, because midnight UTC on May 9 is 8:00 PM on Friday, May 8 in New York. The listed times reflect the configured schedule exactly, but execution is jittered to distribute load, so an hourly deployment can fire up to 9 minutes late.

**Is the feature in beta?**
It is, and requests need the header `anthropic-beta: managed-agents-2026-04-01`. SDK users don't add it by hand, because calls under `client.beta.deployments.*` and `client.beta.deployment_runs.*` send it automatically.